**Preflight checklist before creating a first budgeted session**

Four checks cover availability, data handling and create-time validation for session budgets, the hard dollar caps that Claude Managed Agents enforces on a single session.

1. **Platform and header.** Session budgets are in beta on every model. They are offered through Managed Agents on the Claude API, Claude Platform on AWS, and Claude Models on Google Cloud (Anthropic managed). Requests need the beta header `managed-agents-2026-04-01`.

2. **Data handling.** Managed Agents is not eligible for zero data retention (ZDR). The one exception is self-hosted Managed Agents under Legacy ZDR. Sessions are stateful resources, and their transcripts stay until you delete them. Managed Agents is also not eligible for HIPAA, a status that covers all of its sub-features. The applicable endpoints are `/v1/agents`, `/v1/sessions` and `/v1/environments`.

3. **Model pricing.** The platform measures spend at public list rates, so each configured model needs a public list price. Look at the session's agent, at every agent in the `predefined_agents` list of `subagents` or `workflows`, and at the advisor set in the agent's multiagent configuration. If any of them uses an unpriced model, the create fails with a 400 saying that no list price is available for the model.

4. **Amount format.** `max_list_cost.amount` is a string of whole US cents greater than zero, and `currency` must be `USD`. A decimal such as `"25.00"`, a zero, a negative value or another currency returns a 400.

This Python call follows the amount rules and sets a $7.50 cap:

```python
session = client.beta.sessions.create(
    agent=agent.id,
    environment_id=environment.id,
    budget={
        "type": "limit",
        "max_list_cost": {"amount": "750", "currency": "USD"},
    },
)
```